**Why a subagent's tool call appears in the main thread**

A developer following a multiagent session in Claude Managed Agents (beta) may find a blocking tool call on the primary thread that was actually made by a subagent. This is expected behavior. Blocking events are the ones that wait on your answer, for example a custom tool call or a confirmation request, and the server copies a subagent's blocking events onto the primary thread. The mechanism is called cross-posting.